Crossword solvers depend on accurate hints, so the developer of a hint app on the Claude API refuses any loss of quality. She also suspects a smaller model might do just as well, and wonders whether insisting on quality means that idea never gets tried.

It still gets tried. The "No drop" option in `/claude-api latency-optimize` tests every change that fits. The limit acts afterward, as a filter on which changes are kept: only those that score at least as well as today on the project's eval survive, allowing for normal run-to-run noise. If the smaller model matches today's score on her hint eval, "No drop" keeps it. If it scores lower, it isn't kept.

A change is called a win only when a measurement also shows the wait fell, with the current setup timed beside the change in the same run.